**`DELETE /v1/organizations/spend_limits/{id}` for departing developers**

This call to the Claude apps gateway's admin API removes a spend cap:

```
DELETE /v1/organizations/spend_limits/{id}
```

Use it to delete any per-user cap, one with scope type `user`, when a developer leaves. Configured caps are kept until deleted via the API, so they won't disappear with time. The departed developer's spend and identity rows are handled differently: they age out on the gateway's retention windows, which default to 13 months for spend and 90 days for identity data.